Jonas caps command memory on his Linux box but wants his language server and local database connector left alone, since he relies on both all day.

Claude Code v2.1.246 or later offers `CLAUDE_CODE_TOOL_MEMORY_CGROUP_EXCLUDE`, a comma-separated list of process kinds exempt from the `CLAUDE_CODE_TOOL_MEMORY_LIMIT` cap on Linux and WSL. Every kind he omits is capped.

```bash
export CLAUDE_CODE_TOOL_MEMORY_CGROUP_EXCLUDE=mcp,lsp
```

The kinds are `mcp` (local MCP servers), `lsp` (language servers), `hooks` (hook commands), `plugin` (commands plugins run), `helper` (Claude Code's own helper commands, such as `git`), and `agent` (child Claude Code processes, such as agent teammates). Setting `none` caps every kind, while `all-new` caps only Bash, PowerShell, and Monitor tool commands. Unrecognized names are ignored, so spelling counts. Hooks that can block or change an action, and MCP servers they call, stay outside the cap regardless.